Claude Opus 5.5 costs about 40% less to run than Claude Opus 5, by Anthropic's estimate, for typical workloads that are billed by the token. The savings are not spread evenly. Anthropic said that customers who pay per token will see the largest cost difference in sessions that run longer and carry more context. That kind of Claude Code session, according to Anthropic, had become more prevalent over the six months before it published the estimate.